Responses from the Security posture results endpoint in the Compliance API are not an exact copy of the claude.ai Security posture page, nor of the Activity Feed. They leave out some controls (recommended settings or practices) and some attestations (people's recorded statements about those controls). An integration should therefore not assume that the page, the endpoint and the feed always show the same thing.